A Python program that summarizes with Claude Opus 5.6 on a worker thread must remember whether a request is outstanding. It submits the beta call to a `ThreadPoolExecutor(max_workers=1)` and holds the returned future. Once `done()` reports true, it swaps the value of `result()` into the history and sets the variable back to `None`. In background compaction on the Claude API (beta), that variable is `pending`, typed `Future[BetaMessage] | None`, and `SYSTEM` holds the system prompt:

```python
pending = executor.submit(
    client.beta.messages.create,
    model="claude-opus-5-6",
    max_tokens=16000,
    system=SYSTEM,
    betas=["compact-2026-09-04"],
    messages=history.copy(),
    compaction={"type": "summarize"},
)
```